`BetaManagedAgentsSessionAgent` is the object that describes a session's agent in the beta Sessions API for Claude Managed Agents. It contains the resolved `agent` definition for that `session`. The definition is a snapshot, and the moment it captures is session creation time, so it records the agent as it stood when the session was created.